Credentials can appear correct and still be rejected by Zoom AI Services Scribe, Zoom's file transcription product. The key and secret may look valid but lack authorization for Scribe. They may be the wrong pair copied from the portal, or a mix of Build-platform credentials and non-Build Zoom app credentials. The JWT may also simply be expired. These four likely causes come from the partner-built Zoom plugin in anthropics/knowledge-work-plugins, whose Scribe troubleshooting guide is titled "Common Drift and Breaks".